An engineering firm is building an assistant that studies sensor logs from bridges. Some exports run to 800 MB, new ones arrive daily from several teams, and the developer needs to know how much he can keep stored with Anthropic for reuse across requests.

The Files API on Claude Platform, which stores an upload once and lets later requests refer to it by `file_id`, has two storage limits. A single file can be at most 500 MB. Total storage is capped at 1 TB for each organization.

An 800 MB export is therefore too large for one upload, and he has to split it into pieces of 500 MB or less. Because the 1 TB figure applies to the organization as a whole, uploads from all the firm's teams count toward the same total.